# Troubleshooting: Microsoft 365 connector behavior in Claude Desktop on third-party inference

Claude Desktop on third-party inference has two Microsoft 365 connectors: a remote one hosted by Anthropic and a local one built into the desktop app. Find out which is in use first, because their capabilities and network requirements differ.

**Claude can't work with OneNote or a SharePoint list.**
On the remote connector this is expected. OneNote, SharePoint lists, sharing links, and HTML pages on SharePoint sites work with the local connector only.

**You need device-based Conditional Access, and the remote connector is deployed.**
The remote connector exchanges tokens on the server, and that exchange carries no device identity, so device-based Conditional Access is unsupported there. The local connector supports it through brokered sign-in, on managed Windows and Mac devices.

**The firewall rules were written for the other connector.**
Compare the allowed hosts with what each connector requires from the device:

| Connector | Device egress |
| - | - |
| Remote | `login.microsoftonline.com` and the connector host |
| Local | `login.microsoftonline.com`, `graph.microsoft.com`, your tenant's SharePoint and OneDrive hosts, and `*.svc.ms` |

**Your list of Microsoft Purview sensitivity labels has no effect on the remote connector.**
The label list in `sensitivityLabels` belongs to the local connector's configuration and doesn't apply to the remote one. The remote connector follows the labels that a Claude Enterprise organization blocks for your tenant.